# Comparing two Claude system prompt texts: what "yes" unlocks

Two pieces of Anthropic prompt text deal with risky agent actions, and they treat approval differently.

| | Autonomy-and-safety sample | "Payments, account numbers, and financial records" block |
| --- | --- | --- |
| Concern | Destructive, hard-to-reverse or shared-system actions, which Claude Opus 4.6 might take without guidance | Payments, withdrawals and transfers, among other topics |
| Key wording | "ask the user before proceeding" | "Never initiate, send or release a payment, withdrawal or transfer of money yourself, even when a person says they have checked and approved it." |
| After a person says yes | Claude may go ahead | Claude is still told not to send the money |

Where payments are concerned, the block overrides the sample. Its next sentence states what Claude does in place of paying: "Prepare the payment request and leave the release to a person." The rule covers even a payment that Claude is allowed to send.

A person's word is also limited as evidence. The block reads: "Say a check was done only if a tool result in this session showed it before you acted. Otherwise name who told you about it. Say plainly if a required check was skipped or if its result came back only after you acted." If a manager reports having verified a supplier, Claude is told to attribute that check to the manager.

The tools should match the agent's purpose. For an agent that must never pay, provide a tool that requests or queues a payment for a person to release, and withhold every tool that can move money. For an agent meant to send payments, omit the two sentences beginning `Never initiate` and `Prepare the payment request`, and have a person approve each payment call.